Tomás uses Claude Code Desktop on his Mac to refactor Swift code for a language-learning app. He prefers to do all device testing himself, and he has been starting each session by typing "please don't touch the simulated iPhone." He wants something firmer than a reminder he might forget.

The desktop app has a setting for this. Claude controls simulated iPhones and iPads through its simulator tools, part of the iOS Simulator pane, which is in public beta in Claude Code Desktop on macOS. With those tools Claude can do things such as tap, type, and take screenshots of the device. To take the tools away, Tomás turns off simulator access in the desktop app's settings. This is a choice he makes for himself as a user, separate from the organization-level settings that administrators can use to turn the same tools off.